# Runbook: an export job stalls on one enormous session

**Scope.** This runbook covers jobs that read `GET /v1/compliance/apps/sessions/local/{session_id}/messages`, the Compliance API endpoint that returns the transcript of a local session (a conversation run on a user's machine, such as Claude Code in a terminal). It is available only to Claude Enterprise organizations, coverage of some products is in beta, and it needs a Compliance Access Key with `read:compliance_user_data`.

**Step 1: read the status code.** Very large sessions can fail in two ways that need opposite handling.

**Step 2a: a 429 whose `error.details.error_code` is `transcript_read_server_busy`.** Your organization has not exceeded a rate limit. Sleep for the number of seconds given in `retry-after`, then repeat the identical request, keeping the `page` value if there was one.

**Step 2b: a 400 saying the page is too large to read.** Stop retrying that request. When it carried `order=desc`, start over from the session's first page, oldest first, by dropping both `order` and `page`. Give the client a request timeout of 5 minutes or more:

```bash
curl --fail-with-body -sS --max-time 300 \
  "https://api.anthropic.com/v1/compliance/apps/sessions/local/$SESSION_ID/messages" \
  -H "x-api-key: $ANTHROPIC_COMPLIANCE_ACCESS_KEY" \
  -H "anthropic-version: 2026-10-21"
```

If an oldest-first page fails the same way, follow the "Transcript page too large" entry in the Compliance API errors guide.

**Step 3: write messages in the order received.** All messages rebuilt from one inference call share that call's `created_at`, so sorting by timestamp can scramble neighbors. A message `id` stays the same for as long as its turn is retained, which lets a restarted job recognize messages it already saved.

**Step 4: record the byte caps used.** `tool_use_input_max_bytes` and `tool_result_max_bytes` each default to 10,000 bytes. A value of `-1` asks for the server maximum of about 1 MiB per string, larger values are clamped to it, and `0` produces a 400. `text` blocks always stop at that same maximum, with `"truncated": true` at the bound, and no parameter lifts it.